**Null checks before sending a Zoom command**

Two conditions stop a send before it starts in the Zoom plugin's Windows Video SDK example from Anthropic's knowledge-work-plugins repository. One is a null target user, which makes `SendToUser` return false. The other is a command channel pointer that remains null after a call to `m_sdk->getCmdChannel()` on the `IZoomVideoSDK`. That call is deferred until the first send, so the `IZoomVideoSDKCmdChannel*` is acquired lazily by the class, `CommandHandler`.

```cpp
if (!m_cmdChannel) {
    m_cmdChannel = m_sdk->getCmdChannel();
}

if (!m_cmdChannel) {
    std::cout << "Command channel not available" << std::endl;
    return false;
}
```